A warehouse app lets a Claude Managed Agents (beta) agent look up stock levels through a custom tool, one that the app's own code executes. During a dynamic workflow run, a multi-piece job spread over session threads, one slow lookup got a 400 on reply and crashed the whole listener.

The client should answer a custom tool call whose `evaluated_permission` is `allow` when it arrives. The server can refuse an answer that comes after it archived the call's thread, so the client logs a 400 and goes on. This Python SDK branch belongs in a `match event.type` loop, and `call_tool` is the developer's function returning text:

```python
case "agent.custom_tool_use" if event.evaluated_permission == "allow":
    result = call_tool(event.name, event.input)
    try:
        client.beta.sessions.events.send(
            session.id,
            events=[{
                "type": "user.custom_tool_result",
                "custom_tool_use_id": event.id,
                "content": [{"type": "text", "text": result}],
            }],
        )
    except anthropic.BadRequestError as error:
        print(f"Answer to {event.name} refused: {error.message}")
```